**Q: Why did the router in the Claude Cookbook ticket example call the Excel export question "technical"? Is it matching against a keyword list?**

No fixed keyword list is involved. In the Python routing example of the "Basic workflows" notebook (December 19, 2024), a selector LLM call chooses a support team and is prompted to explain its reasoning first, considering key terms, user intent and urgency level.

For the ticket asking how to bulk export project data to Excel, the selector's printed reasoning pointed to the words "export," "data" and "bulk export," plus the fact that the user had already looked through the documentation. It described the ticket as a how-to question about product functionality whose answer required technical knowledge of the export process, and so ruled out billing, account and a general product inquiry.